The value `efs-2026-10-01` is always present in the `anthropic-beta` header sent by the Anthropic Terraform provider's External Storage data source, `anthropic_beta_external_storage`. Values from the provider's own `betas` go in the header as well. To add further values on top of both, the data source offers its only optional argument, a List of String also named `betas`.